Holding related Model Context Protocol extensions to a common structure requires someone in a position to enforce it. Optional protocol additions that each stand alone have no natural grouping and no shared governance to do that job. The answer given in SEP-2133, the Extensions proposal created on 2025-01-21, is the extension repository: extensions are grouped together, and the repository maintainers enforce structure and conformity across them. This reasoning describes the design at the time SEP-2133 became Final; for binding requirements today, the current MCP specification applies.